"Look for repeated work across test cases" is the fourth revision principle in skill-creator, a skill in Anthropic's claude-plugins-official repository. Claude reads the transcripts of the test runs and checks whether the subagents that ran them independently wrote similar helper scripts or took the same multi-step approach. If all 3 test cases ended with a `create_docx.py` or a `build_chart.py`, that is a strong signal that the skill should bundle the script. Claude then writes it once, puts it in `scripts/` and tells the skill to use it, so that future invocations do not reinvent it.